**An existing block outside the API's reach stops a new allow in Claude Tag**

An organization can block a host with a domain entry that the Claude Tag API (beta, Claude Enterprise only) has no means to change, for example a read-only entry or one in a Bundle that the API can't change. Domain entries are the parts of a Bundle that allow or block hosts. If a request then tries to allow that same host, the API refuses it with status `400` and the message "match.hosts: a network rule of the organization that this API cannot change blocks requests to a host". The value in `error.details.error_code` is `credential_host_restricted`.